Everything on a bike-share operator's Kubernetes cluster is deployed through Argo CD, including a route-rebalancing agent built on self-hosted Claude Managed Agents. The agent is being shut down for good, and the operator wants nothing of it left behind.

Two items fall outside the uninstall's `helm` and `kubectl` commands.

The first is the deployment tool. When Argo CD or a similar tool manages the Managed Agents deployment, its automated sync has to be switched off permanently. A temporary pause for the length of the uninstall doesn't meet that requirement.

The second is storage. The uninstall deletes the sessions' `/workspace` volumes, but what happens to the disks behind them depends on the storage class. With a reclaim policy of `Retain`, those disks stay after the volumes are deleted. The operator checks the policy and, if it is `Retain`, deletes the disks as a separate task.